The Anthropic VC Partner Program, Anthropic's partnership program for venture capital (VC) firms, determines eligibility at Anthropic's sole discretion. Anthropic reserves two rights: to modify the criteria it uses to evaluate firms, and to reject any application. It can exercise either right without providing specific reasons for the determination.